**Managing long Claude conversations from a Google Cloud project**

Developers who want to compact or edit a conversation's context can choose among threshold compaction, on-demand compaction (which has a tool runner compaction helper) and context editing, all in beta. Message threads and Resumable Messages are beta features too. System messages sent mid-conversation are supported without a beta label, although two related features, turn-scoped system messages and mid-conversation tool changes, are in beta. This availability applies to the Messages API on Anthropic's offering for Google Cloud projects, Claude Models on Google Cloud (Anthropic managed).